The frontend-design skill, a `SKILL.md` file in the Frontend Design plugin of Anthropic's claude-plugins-official repository, gives Claude a rule for restraint: "Spend your boldness in one place." Claude is told to let one element of an interface be the memorable thing, to keep everything around that element quiet and disciplined, and to cut any decoration that does not serve the brief, meaning the client's description of what the design is for.